**Acceptance plan: evidence required before a self-hosted Managed Agents launch**

The deployment under review is a self-hosted Claude Managed Agents server on a host. It keeps vault credential secrets in Azure Key Vault. Its agent calls an MCP gateway with `agent_token_header`, which sends the signed agent token in `Agent-Identity-Token` and the vault credential in `Authorization`.

| Claim | Evidence |
|---|---|
| The server's identity has key vault access | Custom role from `iam/azure-key-vault-role.json`, with `SUBSCRIPTION_ID` replaced, assigned on the key vault |
| The secret store works | `validate-store` output |
| The gateway handles agent tokens | `check-gateway` output or a session test |
| The gateway rejects a vault credential without a token | Confirmation from the gateway's owner |

**Secret store.** The server authenticates to Azure Key Vault with Microsoft Entra ID, as it does for Microsoft Foundry. Test against the real key vault before relying on it, on the server's host and with the server's environment:

```bash
./cma-server validate-store -config /etc/cma-server/config.yaml
```

Accept exit code `0` and a final line that says `pass`. A Kubernetes deployment would run the same command as a Job under the server's service account.

**Token header.** `check-gateway` tests `Authorization` by default and one header per run, so this entry needs the flag. The command takes its own settings file:

```bash
./cma-server check-gateway -config check-gateway.yaml -agent agent_011CYm1BLqPXpQRk5khsSXrs \
  -url https://mcp-gateway.example.com/tickets -agent-token-header
```

The command never includes a vault credential. If the gateway requires one to list tools, the run always fails, and a session test takes its place.

**Token-less requests.** A passing command doesn't show that the gateway refuses a vault credential that arrives alone, and a working session doesn't either. Ask the gateway's owner to confirm it.